**Why text chat? Wouldn't video lessons suit a tutor like Rori better?**

Rising Academies chose text for cost reasons. Its Claude-based tools, the math tutor Rori and the teacher support tool Tari, serve users with pay-as-you-go data plans, for whom video content would be cost-prohibitive, according to Anthropic's case study. Product Manager Owen Henkel said that across many regions where Rising Academies works, "people typically purchase mobile data in small amounts—perhaps one gigabyte for a dollar." He added that text conversations use significantly less data than video, which makes the solution more cost-effective and accessible.